**Q: If I could adopt just one habit to make my LLM eval easier to debug, what should it be?**

Save the full trajectory for every task. The audit checklist in Anthropic's eval-audit-and-sweep skill calls this "the single highest-leverage habit for making an eval debuggable." A trajectory is the raw transcript: every message, every tool call and its result, and every error, persisted per task rather than just the final score. When a result surprises you, the transcript shows whether it is a fact about the model or a bug in the eval. Store the grader's own inputs and outputs alongside pass/fail too, so failures can be spot-checked without re-running anything.